**`tools.memory_toolset_20261030.default_config` in `anthropic_beta_bedrock_agent`**

`tools.memory_toolset_20261030.default_config` is a nested attribute of `anthropic_beta_bedrock_agent`, the resource in the Anthropic Terraform provider (in public beta) that represents a Managed Agents agent on Amazon Bedrock. It holds the default configuration applied to all tools in the memory toolset. Two attributes sit inside it, and both are optional: `enabled`, a Boolean, and `permission_policy`, a nested set of attributes.

```terraform
tools = [{
  memory_toolset_20261030 = {
    default_config = {
      enabled           = true
      permission_policy = { always_allow = {} }
    }
  }
}]
```